**When would I still have to hand-write a tool's JSON schema, given that the Claude SDKs can generate it?**

Three situations call for the raw format. One is the manual approach to tool use, where you don't rely on the beta Tool Runner. Another is an SDK that has no tool runner support. The third catches people out: in the Claude PHP SDK, `BetaRunnableTool` generates nothing. It wraps a run closure around a schema that you write by hand. So a PHP developer supplies the tool's name, description and JSON Schema for its inputs, along with the closure that runs it. Automatic generation covers Python, TypeScript, Java, Go and Ruby.